**The Scheduled group in the session list**

The **Scheduled** group is a part of the sidebar's session list in Claude Code Desktop that shows one row for each scheduled task. Clicking a row opens the session of that task's latest run. How the group appears depends on the layout. In the current layout, open the **Group and sort** menu, select **Show**, then select **Scheduled**; the group starts collapsed, so click its heading to expand it. The earlier layout has the group in the session list already, with nothing to turn on.